A travel-booking team wrote code in its flight-search MCP server to join incoming traces. In a fresh test setup, the trace identifier that the code looks for is missing from every call.

The Claude API passes W3C trace context, the `traceparent` value, to MCP servers in `params._meta` of requests such as `tools/call`. It does this for servers connected through the Messages API's MCP connector or the Managed Agents MCP connector. Either of two conditions triggers it:

1. The request to the Claude API has a `traceparent` header.
2. An OpenTelemetry *destination*, a registered OTLP endpoint, receives that request's spans.

The test setup may meet neither. The team can add a `traceparent` header to its requests, or make sure an enabled destination covers the test workspace. One of the two is enough for the server to get the value.